**In the requests Claude for PowerPoint sends our gateway, I noticed a `session_id` inside `metadata.user_id`. That's the same thing as `session.id` in our OTEL traces, right?**

No, despite the similar names, they are separate identifiers. Model requests from a Claude for M365 chat (Claude for Excel, PowerPoint, Word, or Outlook) carry a `session_id` key inside `metadata.user_id`, and its value is an ID the add-in keeps for each saved chat. It does not match the `session.id` attribute on the spans sent to a custom OpenTelemetry collector, so a join between the two won't line up.

The span attribute `session.id` isn't sent to your gateway or model provider at all. To connect spans to those logs, match `request_id` from a completed `agent.stream` span to the logged message `id`.